**Q: Any traps in QuickBooks Payroll data that payroll-prep watches for?**

The payroll-prep skill in Anthropic's small-business plugin gives two cautions specific to QuickBooks Payroll. The first concerns who belongs in the run. Employees carry an employment status that is separate from the active flag, so someone marked active can still be not-on-payroll or on paid leave. Both fields must be read before anyone is included. The second concerns pay rates. A single employee can hold a dozen or more rates, most of them sitting at zero hours. Totals should therefore use the rate that actually has hours against it, not whichever rate is listed first.